**Q: Is there a recommended shell snippet for saving an MCP tunnel connect token on a Docker Compose host (Claude Enterprise)? And how do I know it saved?**

Run this from the deployment directory:

```bash
(
  sudo -v && printf 'Connect token: ' && read -rs TOKEN; echo
  [ -n "$TOKEN" ] && printf %s "$TOKEN" |
    sudo install -m 0400 -o 65532 -g 65532 /dev/stdin data/connect-token &&
    sudo ls -l data/connect-token
)
```

The subshell prompts for the token, checks that it isn't empty, and writes it to `data/connect-token` with mode `0400` and owner and group `65532`. The final `ls -l` is your check: the listing should show the current time and a size above zero. The token itself comes from an Owner (Owner or Primary Owner) and is named for this host.